The habit-review lesson in Claude Academy's "Introduction to Claude Tag" course has one key takeaway: the habits for working with Claude are the team's, not one person's. Two actions follow from it. The team checks the habits together instead of leaving the review to an individual, and it writes the outcome down in a place where Claude can read it.